**Q: I'm new to Claude Managed Agents and keep seeing the word "dreaming." What does it actually do, and can it change my agent's memory without my seeing the change first?**

A: Dreaming is a scheduled process in Claude Managed Agents. It reviews agent sessions and memory stores, extracts patterns from them, and curates memories so that agents improve over time. Whether it changes memory unseen is up to you, since the developer chooses how much control to keep. You can let dreaming update memory automatically, or you can review its changes before they land. Anthropic launched dreaming as a research preview on May 19, 2026, with access by request.